**Threshold vs on-demand compaction: does the summarizer see the model's thinking? We want custom summary wording.**

Custom wording goes in the `instructions` parameter of the Claude API's server-side compaction, which takes your own summarization prompt. Whether the summarizer sees the earlier thinking depends on the kind of compaction.

On models with preserved thinking (Claude Fable 5.1, Claude Opus 5.5 and Claude Haiku 5.5, among others, where `thinking` blocks are bound to the conversation that produced them), threshold compaction with custom `instructions` writes its summary without the earlier thinking. On-demand compaction, the beta `compact-2026-09-04`, has a summarizer that always reads the earlier thinking. That beta's availability depends on the model and platform, so confirm it before designing around it.